**My teammate sees the `web-fetch` agent in Claude Code and I never do. I'm on Amazon Bedrock. Is that the reason?**

Yes. The `web-fetch` subagent, which reads web pages for Claude, is off whenever Claude Code doesn't fetch feature flags, and Amazon Bedrock is one such case. Setting `DISABLE_TELEMETRY` has the same effect.

Other setups turn it off as well, including these two: you disabled the subagent yourself, or you connect through an LLM gateway while running Claude Code v2.1.330 or later. These are examples and may not cover every case. With the subagent off, Claude calls the WebFetch tool itself and the model used for background tasks reads the page.